The Fourthwall plugin for Claude, which makes custom merch from a logo or image, lists several image and brand tools on its marketplace page. Two refer to images: `analyze-image` and `confirm-image-upload`. The brand tools come in two sets of three. One set is `brand_analyze`, `brand_analyze_start` and `brand_analyze_status`, and the other is `brand_extract_assets`, `brand_extract_assets_start` and `brand_extract_assets_status`.